**Existing user profiles in EFS onboarding on Google Cloud**

A user profile identifies one end customer of a platform, and its ID (starting with `uprof_`) goes on every request the platform makes for that customer. In Enterprise Frontier Safeguards (EFS), in beta on Claude Models on Google Cloud (Google managed), onboarding a new customer uses a call that both creates the profile and marks it as eligible. An end customer who already has a profile is a special case: the platform marks that existing profile as eligible and does not create another one.